**Flashcards: authorizing application calls on Claude Platform on AWS**

All action names below carry the IAM prefix `aws-external-anthropic:`.

**Front:** A chat backend sends an API key as a bearer token and does not sign requests with AWS SigV4. It calls `POST /v1/messages`. Which actions does it need?
**Back:** It needs `CallWithBearerToken` to authenticate that way and `CreateInference` for the route.

**Front:** What can a key holder call if `CallWithBearerToken` is its only grant?
**Back:** The action authorizes no route. It is an authentication-layer permission, and each call needs its own route-mapped action beside it.

**Front:** The backend starts sending the `anthropic-beta` header to `POST /v1/messages`. What changes in the policy?
**Back:** Nothing changes. Beta variants of a route have no separate IAM action, so `CreateInference` covers the request.

**Front:** Name the actions that have no public API route.
**Back:** There are four: `CallWithBearerToken`, `AssumeConsole` (opening the Claude Console), `ListAccountRateLimitIncreaseRequests`, and `CreateAccountRateLimitIncreaseRequest`. The two rate limit increase request actions are absent from the route-to-action mapping tables because they have no route to list.

**Front:** How does CloudTrail classify the backend's inference calls?
**Back:** They are Data events, the class for high-volume, data-plane operations.

**Front:** Which other action families share that class?
**Back:** Batch, model, file, skill, user profile, and usage and cost actions are Data events. So are the Claude Managed Agents actions, with the exception of vault and webhook actions, which are Management events.